# Configuration audit for the move to Claude Code 2.1.323

Work through this list when updating to version 2.1.323 of Claude Code, which shipped on November 12, 2026. Items are sorted by how much attention they need.

**Can stop Claude Code from starting**

- [ ] Validate every file passed with `--settings`. Start-up was changed to halt if the file is invalid JSON and includes a `sandbox` key, regardless of whether that key enables or disables the sandbox.

**Can change behavior**

- [ ] Search for proxies set only through `ALL_PROXY`. Requests for organization settings and policy stopped using them. If the network needs a proxy for those requests, set `HTTPS_PROXY`.
- [ ] List the environment variables that a managed settings `policyHelper` reads. Values from user files or `--settings` files no longer reach it; put them in managed `env` or the launching shell.

**Can cause a repeat prompt**

- [ ] Compare approval entries with the server names in the project's `.mcp.json`. Matching became exact, and an entry with another spelling leads to the approval question again.

**Produces a warning only**

- [ ] Note plugins that use the `agent` setting. It was deprecated but still applies. Warnings show at startup, in `claude plugin list` and in `claude plugin validate`.

**Needs no action**

- [ ] Recognize leftover `subagentStatusLine` keys. The setting was removed, subagent rows always take the default look, and files holding the key load as they did before.